Every time a new hire joins, Omar, who runs IT at a logistics firm, sends the same checklist explaining how to sign in to each company service from Claude, one at a time. He would rather approve a service once for everybody.

Auto-connect does that. Connectors link Claude to apps and services, and normally, enabling one for an organization only makes it available: each person still has to authenticate individually before using it. With auto-connect, the connector is authorized once for the entire organization, and team members inherit access automatically on first login. For connectors set up this way, Omar's new hires get access when they first log in, without the separate sign-in from his checklist. Auto-connect is available for Team and Enterprise plans on Claude.